**How tres-report-create handles an empty lookup**

The `tres-report-create` skill in the TRES Finance plugin for Claude Code reads an empty `results` from its lookup by report name as a silent failure, never as "in progress". Claude is told not to report success. It re-checks the trigger: params must be variables rather than inline literals, named exactly `exportName`, `exportFormat`, `currency`, `outputFormat` and `timestamp_*`, with correct types. It then re-triggers once. Should the second attempt also leave no row, Claude stops and tells the user that the report failed silently and could not be created.